Users can look through a newly built plugin's files and accept it with a button press, because the package shows up in the Cowork chat as a rich preview. The file name is predictable: `code-reviewer.plugin`, for instance, comes from a `plugin.json` manifest whose `name` is `code-reviewer`. Both the naming rule and the preview are described in create-cowork-plugin, a skill in Anthropic's knowledge-work-plugins repository that ends by delivering a `.plugin` file.